Ifeoma, a graduate student setting up lab tooling, has a fixed token for an MCP server and wants a complete Terraform block to adapt instead of assembling one field by field.

Anthropic's example for the `anthropic_beta_vault_credential` resource, which manages a credential stored in a vault, looks like this:

```terraform
resource "anthropic_beta_vault_credential" "example_beta_vault_credential" {
  vault_id = anthropic_beta_vault.example_beta_vault.id
  auth = {
    static_bearer = {
      token_wo         = "bearer_exampletoken"
      token_wo_version = 1
      mcp_server_url   = "https://example-server.modelcontextprotocol.io/sse"
    }
  }
  display_name = "Example credential"
  metadata     = { environment = "production" }
}
```

Here `vault_id` takes the `id` of an `anthropic_beta_vault` resource, so the credential is created in that vault. The `static_bearer` block carries the write-only token, its version companion and the server URL, while `display_name` and `metadata` label the credential. The token and URL are placeholder values, which Ifeoma replaces with her own. Because `token_wo` is write-only, setting it needs Terraform 1.11 or later.